**A colleague says "Use connect tokens for this tunnel" is how you spot an alpha install. True?**

Only partly. On a Claude Enterprise MCP tunnel's page, that prompt, or a **Beta token**, appears for two different starting points. One is a tunnel still running a `3.0.0-alpha` release of the Helm chart. The other is a tunnel on release 3.0.0 or later that was upgraded from alpha earlier.

The two need different procedures: the `3.0.0-alpha` install takes the alpha-release upgrade, and the 3.0.0-or-later install takes the regular upgrade to a new release. The page looks the same for both, so find out which release the install runs before choosing. In either case, go through the research preview upgrade checks first.